# Code review: an MCP connector configuration

A pull request adds this fragment to a Messages API request that uses the MCP connector (beta), the Claude Platform feature for calling tools on remote Model Context Protocol (MCP) servers.

```json
{
  "mcp_servers": [
    {
      "url": "http://example-server.modelcontextprotocol.io/sse",
      "name": "example-mcp"
    }
  ],
  "tools": [
    {"type": "mcp_toolset", "mcp_server_name": "example-mcp"},
    {"type": "mcp_toolset", "mcp_server_name": "example-mcp"}
  ]
}
```

**Missing `type`.** A server entry needs `type`, `url` and `name`, all strings. Please add `"type": "url"`. No other value is currently supported.

**Wrong scheme.** The `url` value must start with `https://`, and this one uses `http://`.

**Duplicate toolset.** Each server's `name`, its unique identifier, must be referenced by exactly one MCP toolset through `mcp_server_name`. Two toolsets point at `example-mcp` here, so remove one.

**No credential.** The pull request description says the server is protected by OAuth. The connector accepts an OAuth Bearer token in `authorization_token`. That string is optional in general, but a server that requires a token needs it filled in.

**Planned follow-up.** The description also proposes attaching a local STDIO server next. The connector can't connect to one directly. It needs a server publicly exposed through HTTP, using either SSE or Streamable HTTP.

The corrected fragment:

```json
{
  "mcp_servers": [
    {
      "type": "url",
      "url": "https://example-server.modelcontextprotocol.io/sse",
      "name": "example-mcp",
      "authorization_token": "YOUR_TOKEN"
    }
  ],
  "tools": [
    {"type": "mcp_toolset", "mcp_server_name": "example-mcp"}
  ]
}
```